**Retiring a hand-kept spreadsheet of connections**

A dog-grooming franchise tracks in a spreadsheet which outside logins its appointment agent has stored for each branch. The sheet is always out of date, and a developer wants to generate it instead.

With Claude Models on Google Cloud (Anthropic managed), a read-only job is enough. Credentials live in vaults, and the IAM permission `vaults.get` covers both credential reads:

```
GET /v1/vaults/{vault_id}/credentials
GET /v1/vaults/{vault_id}/credentials/{credential_id}
```

`roles/claude.viewer` includes `vaults.get`, along with `vaults.list` for finding the vaults through `GET /v1/vaults`. After that role is granted on the Google Cloud project, the job can list the vaults and record which credentials each one holds.

One column cannot be filled this way. The service never returns a credential's secret fields, so the generated sheet shows what exists without the secret values.